To get rid of both Claude Code's `/auto-mode-setup` command and the "Teach auto mode about your environment?" dialog that offers it, don't reach for `disableBundledSkills`. That setting leaves the command on, since it is built in and isn't one of the bundled skills. What works is the following entry in `~/.claude/settings.json`:

```json
{"skillOverrides": {"auto-mode-setup": "off"}}
```

The setting responsible is `skillOverrides`, which still covers this built-in command.